**Q: We log hours on tickets and want totals per feature. Does the Canopy spec cover that, and how would I type a duration?**

It covers both. In the Canopy build plan from Anthropic's archived riv2025-long-horizon-coding-agent-demo repository, users set a time estimate on an issue and log work to record time spent, entering durations in formats such as "2h 30m", "1d" and "3h". The remaining estimate is calculated. Time rolls up from child issues to give a total on the epic, Canopy's special issue type that other issues are linked to. The plan also lists time reports per issue, per sprint and per user.